A yoga studio manager has her designs and now asks where everything ends up: will the posts and the member emails all land in the same tool?

They take different routes in the example workflow of the canva-creator skill, from Anthropic's small-business plugin. For a calendar of six social rows and two email rows, the gotchas file shows:

```
Stage 3: Drafts 6 social captions + 2 full emails (subject + preheader +
         body) as plain text.
Stage 4: Stages 6 social posts in HubSpot. Surfaces 2 emails inline for
         owner to copy into their email tool.
```

Each social row gets a caption and is staged as a post in HubSpot. Each email is written as plain text with a subject, preheader and body, then shown inline so the manager can copy it into her email tool. Emails stay text-only because Canva's email templates produce placeholder graphics.